Three overall ratings are available to a manager reviewing an employee: Exceeds, Meets or Below Expectations. The rating is followed by a 2-3 sentence summary, strengths backed by specific examples, and development areas paired with specific, actionable guidance. The review then covers Goal Achievement and Impact and Contributions before closing with a Development Plan and a Compensation Recommendation. This is the structure of the manager review template supplied by `performance-review`, a skill in Anthropic's human-resources plugin from the anthropics/knowledge-work-plugins repository.